Shutting down her ticket-booking service, Elena sometimes sees a browser action fail halfway because the connection to the browser disappeared underneath it. Her cleanup method disconnects from the browser on its first line.

The order matters in a driver for the beta browser toolset (`browser_toolset_20260801`) in the Anthropic TypeScript SDK. The `close()` method of the base class, `BetaAbstractBrowserToolset20260801`, waits for calls in flight. A driver that overrides `close()` should therefore call `await super.close()` first and close its own backend only afterwards:

```ts
override async close() {
  await super.close(); // first: it waits for calls in flight
  await this.backend.close();
}
```

Here `this.backend` is whatever reaches Elena's browser, such as a DevTools client or a hosted browser's API. The tool runner never calls `close()`, so her application still calls `await browser.close()` itself, typically in a `finally` block.